When a pinned agent in the Claude Tag gateway sample from anthropics/claude-tag-wif-gateway-sample stops matching without warning, its channel may have been deleted and recreated. Reusing the old name does not help, because agent identity follows the channel and the new channel brings a new agent and subject. Organization mappings survive the change; exact pins do not. The repair is to take the new subject from the authorization log, verify it begins with the organization's Subject prefix, and edit `config.yaml`. The log entry to look for is the new channel's first request, recorded as `unmapped_subject`.